**Traffic that looks less artificial**

Mei-Ling sent one identical query to her Model Context Protocol (MCP) server at a flat pace, and her manager objected that real users ask different things and arrive in growing numbers.

MCP Inspector load testing has groups of flags that shape the traffic, each requiring `--load`:

| Goal | Flags |
| - | - |
| Varying the arguments | `--load-args-file`, `--load-args-random`, and placeholders such as `{{seq}}` in argument values |
| Scenarios | `--load-scenario` |
| Stepped and ramped load | `--load-steps`, `--load-ramp`, `--load-step-by`, `--load-step-duration`, `--load-stop-on-breach` |
| Open loop | `--load-open-loop` |

For different questions, Mei-Ling turns to the first group. For a mix beyond one tool, she uses a scenario, and for growing numbers, the stepped and ramped group. Some pairs of `--load-*` flags cannot be combined, and such a pair exits `1` with the envelope `code` `load_flag_conflict`.